Event handlers are already in place when a Zoom Video SDK Unity app joins a session, provided it follows the order that the Zoom plugin for Claude lays out. The SDK wrapper is initialized and SDK events are bound ahead of the join, in the stages between fetching a backend token and entering the session. In the plugin's Unity Lifecycle Workflow document, found in anthropics/knowledge-work-plugins on GitHub, the flowchart runs from "Initialize Unity wrapper" to "Bind SDK events" to "Join session."